Changing where a Claude Console workspace's data is stored, or setting its human review, calls for an access token. A Console Admin API key isn't allowed to make that change, whether **Allow API keys to perform sensitive actions** is off or on. The limit applies to `POST /v1/organizations/workspaces` and equally to `POST /v1/organizations/workspaces/{workspace_id}` in the Admin API, whenever the request sets External Storage or human review through the field `inference_data_privacy`.